Groundwork comes ahead of any change to imports or clients when you leave Claude Models on Google Cloud (Google managed) for Claude Models on Google Cloud (Anthropic managed). If a workload depends on zero data retention (ZDR), read the data retention terms before moving it. Finish all of the account setup, install the SDK package containing the Anthropic managed client, and put your project and workspace ID in environment variables. Every identity that will call Claude also needs an IAM grant, and the role is `roles/claude.user`.